Priya has inherited the phone-reporting integration at a property management firm. She has heard that some of the call-record interfaces it depends on are being retired, and she wants one place that lists what is going away, when, and what replaces it.

The Zoom plugin, a partner-built Claude plugin in the anthropics/knowledge-work-plugins GitHub repository, keeps that overview in a reference file inside its phone skill:

```
partner-built/zoom-plugin/skills/phone/references/deprecations-and-migrations.md
```

The file, titled "Deprecations and Migration Notes (Zoom Phone)", has four parts. A timeline extracted from the docs gives the deprecation dates. An API migration map pairs old endpoints with new ones. A webhook migration map traces how event names change. A compatibility strategy covers storage fields, adapters and naming. Priya can read the timeline first to set deadlines, then check her code against both maps.